Priya, a project coordinator, knows that someone mentioned when a project is due, but she has no idea how they phrased it. Another day she wants a message whose wording she remembers well. She asks whether she should search the same way both times.

According to the slack-search skill in the partner-built Slack plugin (repository anthropics/knowledge-work-plugins), Slack offers two search modes for different needs. Natural language questions, such as "What is the deadline for project X?", are best for fuzzy, conceptual searches where the exact keywords are unknown. Keyword search, such as `project X deadline`, is best for finding specific, exact content.

Priya's first search calls for a question in plain words, since she cannot guess the terms used. Her second calls for keywords, since she knows what the message says.